**Sam is partway through Claude Code 101: the record**

A member with the address sam@example.com enrolled in the Claude Academy course Claude Code 101 on October 3, 2026 at 16:20 UTC, has started it, and has no badge. The Admin API represents that situation as follows, with every time in UTC:

```json
{"type": "academy_enrollment", "id": "acen_01JABCDEFGHXYZ",
 "actor": {"type": "user_actor", "user_id": "user_01J3K4L5M6N7P8", "email_address": "sam@example.com"},
 "course_id": "acco_tk9do23ky8ac", "course_title": "Claude Code 101",
 "status": {"type": "in_progress"},
 "created_at": "2026-10-03T16:20:00Z", "updated_at": "2026-10-04T09:12:30.500000Z",
 "badge_issued_at": null}
```

The top-level `type` names the object: `academy_enrollment`.